**Q: Our architect wrote "Claude Models on Google Cloud (Anthropic managed)" in the design. I reached for `anthropic-java-vertex` out of habit. Is that the one she means?**

That product name maps to a different artifact. For Claude Models on Google Cloud (Anthropic managed), the Anthropic Java SDK provides `anthropic-java-google-cloud`, and it is in beta, which is worth flagging back to your architect. `anthropic-java-vertex` also exists, as a separate cloud artifact.

Whichever of the two a project uses, the installation rule is the same. It goes next to `anthropic-java`, which stays in the build, and it carries the same version number. For your design, that means `anthropic-java` at `3.24.0` together with `anthropic-java-google-cloud` at `3.24.0`.